Gate 3 of Chain 1 in Claude for Manufacturing is where the estimator confirms the part design, and `approval-gates.md` limits a yes there to what was shown. It covers this model, identified by its document reference or by the hand-entered feature list. It also covers these tolerances as read, these datum assumptions with every inferred datum named, this operation list, and the answers given to the questions the model raised.